The head of a small food bank has a long list of possible uses for AI and keeps postponing the choice, waiting until the ideal first project becomes obvious.

Kristy Crabtree, Global Lead of Technology for Programs at the International Rescue Committee (IRC), would tell her that the ideal project does not exist. Asked by Anthropic what organizations should do when figuring out where to begin with AI, Crabtree said, "There's not a perfect place to start." Her advice was to begin with something that is easy to measure, or something where it is easy to know whether it is working well. She spoke from the IRC's Burkina Faso pilot, which tested whether Claude could efficiently generate high-quality visualizations from inconsistent tally-sheet data and whether people would trust them, use them with poor connectivity, and bring them into program decisions.